**Q: Can `anthropic_beta_memories` show just one level of a memory store, like a directory listing, instead of everything nested underneath?**

Yes, through `depth`. This argument of the Anthropic Terraform provider's `anthropic_beta_memories` data source sets how far below `path_prefix` to list. The default, `0`, returns every memory below the prefix. With `1`, only the direct children are listed, and deeper memories are grouped into `memory_prefix` items.

```hcl
data "anthropic_beta_memories" "top_level" {
  memory_store_id = "memstore_..."
  path_prefix     = "/notes/"
  depth           = 1
}
```

Each entry in `items` has a `type` of either "memory" or "memory_prefix", which tells you whether it is a memory or one of those groupings.